The reference custom tool loop for Claude Managed Agents in TypeScript covers failures that a simple streaming loop leaves open. The simple version opens a single stream and awaits each tool run and each send inline. It has no handling for dropped streams or restarts, and a tool error or a failed send stops it. The reference loop keeps each call's state from the session's own events, so it can reconnect or restart, and it retries failed sends. It needs `@anthropic-ai/sdk` 1.19.0 or later. A tool that was running when the process died runs again, so tools must be safe to repeat.